Lab results from an outside vendor have just arrived, and Dev, a clinical data manager, has to load them into Medidata's Data Connect while following his company's standard operating procedures (SOPs). He has a dozen browser tabs open and no clear answer.

Platform Help, a service of the Medidata connector in Claude, gives Claude access to Medidata's Knowledge Hub documentation and FAQs, and all Medidata platform users can access it. Dev can ask, "We need to import external lab data into Data Connect. How do I do this and ensure alignment with our SOPs?" and integrate the answer with his internal documents. The same service handles questions such as how to create a derived dataset in Data Connect, how to configure edit checks for Rave EDC, and when the last release of Clinical Data Studio was and what features it included.